An NDA, a SaaS agreement, a body leasing arrangement or a B2B, IT, IP or legal services contract governed by Polish law can be prepared, edited, analysed or audited for risks with one skill in the Lawtern plugin from the Claude marketplace. The same skill works on annexes, settlements, and terms and regulations. It is named umowy, and Lawtern's listing warns that its answers are not legal advice.